**Q: I typed `set ANTHROPIC_API_KEY=...` in CMD, so Claude Code has my key for good on Windows now, doesn't it?**

No, the `set` command in CMD covers only the current terminal session. A permanent setting on Windows goes through the system dialog:

1. Open System Properties, go to Advanced, and choose Environment Variables.
2. Click "New" under "User variables".
3. Enter `ANTHROPIC_API_KEY` as the variable name.
4. Enter your API key as the variable value.
5. Click OK, then restart your terminal.

The restart is easy to skip, and skipping it is a common cause of trouble. Once the variable is in place, Claude Code prioritizes the key over a subscription login and charges its API account at pay-as-you-go rates.